Where did the work happen? The Claude Code Analytics API gives two answers for every record it returns through the Admin API. One is the kind of terminal or environment, which might read `tmux`, `iTerm.app` or `vscode`, among other possible values. The other is whether the sessions ran remotely or locally, shown as `true` for remote and `false` for local. The environment name is stored in `terminal_type`, and the flag is `is_remote`.